A technical lead is sketching her team's system as a clickable diagram and wants people to tell at a glance which boxes belong to the screen, the server, or the database. She needs a consistent set of background colors for a light page.

The code-map template (`code-map.md`) in the playground skill of Anthropic's Playground plugin, kept in the GitHub repository anthropics/claude-plugins-official, defines a light-theme layer color palette. A layer is a logical grouping of components, and each component is drawn as a node, a rounded rectangle. The six layers and their node fills are:

- Client/UI: #dbeafe
- Server/API: #fef3c7
- SDK/Core: #f3e8ff
- Agent/Logic: #dcfce7
- Data: #fce7f3
- External: #fbcfe8

She assigns every component to one of these layers and puts that layer's value in the node's `color` field, so components of the same layer share a fill.